**I've misplaced the client ID for the Claude Console app. Can I still allow it in Google Admin? We run Claude Models on Google Cloud (Anthropic managed).**

You can skip the client ID search if the Google Admin console already knows the app. With the **Service Settings** privilege, go to **Security > Access and data control > API controls**, and then take the path that fits:

- If the app is already under **Configured apps**, click **Manage App Access**, point to the app, and click **Change access**.
- If someone requested access to it, click **Apps pending review**, point to the app, and click **Configure access**.

Both paths continue with the usual **Scope** and **Access to Google data** choices. If neither applies, use **Configure new app** and search for `713353885684-ipfv4m15r2hpjl35kb76napu1lghk3mc.apps.googleusercontent.com`.